**Helm release name for the MCP tunnel stack: any restrictions?**

*I wanted to call my Claude Enterprise MCP tunnel release `tools-gateway`. Problem?*

Yes, a practical one: the Helm release name should contain `mcp-tunnel`. When it doesn't, the names of the Deployment, Secret, and Job start with `<release-name>-mcp-tunnel`. With your choice they would begin with `tools-gateway-mcp-tunnel`, and the commands in Anthropic's MCP tunnel setup and maintenance instructions wouldn't find them.

A name such as `mcp-tunnel-3` keeps the needed string and avoids that prefix. It also stays distinct from any existing install named plain `mcp-tunnel`, whose name you shouldn't reuse because that can replace the running stack.